**If I never set effort, what does Claude Sonnet 5 use?** A colleague told me the default changed from Claude Sonnet 4.6, and honestly I'm hazy on what effort even controls.

**Answer:** Your colleague is mistaken: the default is `high` on both Claude Sonnet 5 and Claude Sonnet 4.6. Effort is a Claude API parameter that sets the balance between Claude's intelligence and the tokens it spends. Lowering it gives up some capability in return for faster responses and lower cost. At `high`, Claude Sonnet 5 balances token usage and intelligence for most use cases, so leaving the parameter alone is reasonable at first. The full set of levels to experiment with is `low`, `medium`, `high`, `xhigh` and `max`.